A proxy that refused CONNECT became a cause of failure for one Claude Code feature in version 2.1.326, released on November 16, 2026. From that version, the feature's requests through a proxy traveled in a CONNECT tunnel, so a refusal by the proxy stopped it with an error. The feature whose proxy connection changed in this way was Remote Control.